Colleagues at a sailing-charter company disagree about how to start their booking-summary agent. One prefers a guided walkthrough in the Console, the other prefers a typed command, and both suspect that either route will open with a demand for keys.

For Claude Managed Agents, Anthropic's hosted agent product, the two routes match in shape. The Console quickstart and the `/claude-api managed-agents-onboard` flow share one four-part arc: describe, agent, environment, session. The developer describes the job, settles the agent config (tools, skills, model, system prompt), sets up the environment (the sandbox) and reaches a session, meaning one run.

Both also share a philosophy called "value before credentials": the developer goes from an idea to a runnable session design before any authentication is requested. In the command's flow, credentials are collected once at session setup, where they bind through `sessions.create()`.